# Design note: who owns what in a Claude Enterprise access plan

**Context.** Our groups exist, so the rollout has reached Access, the second of the five Claude Enterprise deployment decisions. The task is to settle which groups get which surfaces and when. A surface is any place members use Claude. A contract can include several, such as Claude chat, Claude Cowork, Claude Code and Claude for Microsoft 365, and most Claude Enterprise contracts let the organization switch on every surface they cover. We will time each grant to the rollout strategy and will not enable everything together.

**The rollout lead owns the grid of groups and surfaces.** That includes Claude Code, which follows the ordinary grant path: it is turned on for the organization and then attached to the roles of the groups that use it.

**The platform lead owns Claude Code's boundaries.** Unlike the other surfaces, Claude Code runs inside the engineering environment, so it has a boundary configuration of its own. That configuration is kept in Claude Code's managed settings and states which files, commands and network destinations it can reach for each group. It is usually written by the platform or engineering lead, since that person knows each team's repositories, and we follow that pattern. The rollout lead picks the groups, and the platform lead defines the reach.

**An authorized administrator owns the organization default model.** It can be set by an Owner, a Primary Owner, or a custom role holding the Identity & Access permission. Once chosen, it stays in place through model releases until it is changed, so moving to a newer model will require someone with that authority to update it.